**Q: Push or pull? And who ends up holding the data: OpenTelemetry logging versus the Claude Compliance API?**

OpenTelemetry is push, and you hold the data. Cowork's OpenTelemetry logging and Claude Code monitoring stream per-event telemetry while the activity is happening. The events include token, cost, and host metadata, and they land in a collector that your organization runs.

The Compliance API is pull, and Anthropic holds the data. Anthropic retains per-session transcripts, and the API hands them over when you send a request for them, authenticated with a Compliance Access Key. The session endpoints cover Claude Enterprise data only.

The unit differs as well: OpenTelemetry delivers individual events as they occur, whereas these Compliance API endpoints deliver a retained transcript for each session.